**Eight points where a memory plugin acts**

Eight hooks, meaning event-triggered actions, connect one Claude marketplace memory plugin to Claude Code. They cover the submission of a prompt (`UserPromptSubmit`), the moments before and after a tool call (`PreToolUse`, `PostToolUse`), the point before a conversation is compacted (`PreCompact`), the end of Claude's response (`Stop`), and a session's start and end (`SessionStart`, `SessionEnd`), with `StopFailure` completing the set. The plugin using all eight is Cognee Memory.